Broken traces and broken log correlation are the result when an implementation of the Model Context Protocol (MCP) adds a namespace to the OpenTelemetry trace key in `_meta`, for instance by sending `io.modelcontextprotocol.traceparent` where plain `traceparent` is expected. The unprefixed name is a deliberate exception to the DNS prefixing convention for `_meta` keys. The warning against the namespaced form comes from SEP-414, an MCP proposal dated 2025-04-25 that reached Final status and is preserved as a historical record.